Getting a refund, returning an item, or sorting out a problem with an order means dealing with the seller. If Claude Duet ordered shipping labels and the buyer wants to send them back, the buyer reaches out directly to the store that sold them. The store is the right contact for orders paid through Shop Pay (Shopify's wallet) in Claude Duet, the research preview for US users on Pro and Max plans.